The Claude Agent SDK, packaged as `claude-agent-sdk`, is a library that runs the agent loop inside your own process, on your own infrastructure. It is a different product from Claude Managed Agents, a hosted REST API where Anthropic runs both the loop and the sandbox and you drive it through the standard Anthropic SDK's beta surface. The two complement each other: a typical flow is to prototype locally with the Agent SDK and run in production on Managed Agents.